Marisol runs IT for a security consultancy on a Claude Enterprise plan, and she has drafted a schedule for moving staff to Claude Desktop on a cloud provider. Her spreadsheet treats every model as something that will simply be there after the move, including the special one her penetration testers had to apply for.

That assumption needs correcting. Some Claude access, including verification programs and restricted models, is granted to an organization through a verification program and then turned on separately for each platform the organization uses. Approval on Claude Enterprise is therefore only part of the picture, because the access also has to be turned on for the cloud platform. Marisol should list every program and restricted model her teams rely on today, give each one its own step in the migration plan, and allow lead time for it.